**`image.tag` and `image.references` before the switch**

`image.tag` and `image.references` are values that can appear in `cma-values.yaml`, the sandbox values file of a self-hosted Claude Managed Agents environment. Ahead of switching that environment to Agent Sandbox `v1beta1` on GKE, confirm that whichever of them is present matches the release the server runs. In the same edit, delete `gke.sandboxAPIVersion` if you had set it. Each environment's file gets both checks.